**Advice column: "My Claude API conversations have grown too long"**

*My tutoring app runs sessions that go on for hours. To keep requests small, my code drops the oldest exchange before every call. Replies now seem slower to start. What should I do?*

Your trimmer is working against prompt caching. The Claude API cache stores the opening part of a prompt, the prefix, so that later calls skip reprocessing it. An edit to anything already sent can restart that cache, which is why history should be append-only: add to the end and leave the rest alone. Removing an old exchange on the client each turn restarts the cache each turn. You get a smaller request and lose the cache read, an expensive trade when the aim is speed.

Sometimes history really has to shrink, and the platform has two server-side ways to do it. Context editing clears older content, and it restarts the cache only when a clear happens. Server-side compaction summarizes, and it restarts the cache only when a summary is made. With context editing, clear enough at once that each restart pays for itself, then use your eval (your quality test set) to confirm that recall of earlier material holds up.

There is a second reason to examine that trimming code. Under preserved thinking, the Claude API checks some of the edits made to conversation history. An application that changes earlier history, as yours does, may need a preserved-thinking migration. Look up which edits the API checks in Anthropic's Preserved Thinking documentation before deciding what to keep.